Spellbook's Word add-in puts Claude-powered agents inside Microsoft Word, where they spot issues, negotiate terms, and revise agreements directly in the document. Lawyers therefore keep their file format, formatting, and habits. CEO Scott Stevenson describes the add-in as "kind of like Claude Code, but for contracts." Two further features sit around it: a drafting tool that retrieves language the team has used before, and a chat that answers questions with citations a lawyer can check.